**We run on Claude Models on Google Cloud (Anthropic managed). As I understand it, the tier spend caps are only for the direct Claude API. Correct?**

That's mistaken. The monthly spend caps of $500 USD (Start), $1,000 USD (Build) and $200,000 USD (Scale) also apply on Claude Models on Google Cloud (Anthropic managed), and on Claude Platform on AWS too. The confusion is understandable: the Claude Console shows **Custom tier** for every organization on those platforms, and the real Custom tier has no monthly cap. There, the label doesn't reflect your usage tier. Some details do differ by platform, such as how spend is counted and how you raise the cap, so check the spend limit guidance for yours.